**Choosing a Claude Console role on Claude Platform on AWS**

Someone who needs to read rate limits, cost, and usage for a Claude Platform on AWS organization is served by the **Developer** role in the Claude Console. Someone who needs every page and setting offered on this platform signs in as **Admin**. The role alone doesn't settle everything: on **Credential vaults**, **Agents**, **Workspaces**, and similar pages, both roles see and manage what the signed-in principal's IAM policies permit.